Batch rendering, template creation and workflow setup each have matching tool names in Orshot's Claude marketplace listing. For batch rendering there are `orshot_batch_render` and `orshot_batch_render_template`. For templates there are `orshot_create_template_design`, `orshot_duplicate_template` and `orshot_create_template_folder`. Workflows have `orshot_create_workflow`, dynamic URLs have `orshot_create_dynamic_url`, and embeds have `orshot_configure_embed`. All eight are tools of the Orshot connector, which lets Claude generate images, PDFs and videos from templates.